"Response font" in the refreshed look on Claude for iOS sets the typeface of Claude's responses. It offers two choices, "Anthropic Sans" and "Anthropic Serif." To change it, open Settings, tap "Appearance," tap "Response font," and choose one. When Settings shows no Appearance entry, "Response font" is on the main Settings list.